**Q: Gates only take code out of reach, so why does the Claude Security plugin bother reviewing them? And what if our maintainer rewrites one?**

A gate, the patch that closes off unused default-reachable code, is itself new code, and new code can introduce new bugs, including memory-safety bugs. For that reason Stage 1 (Default Attack Surface Reduction) of the Claude Security plugin's attack-surface-analysis skill has Claude adversarially review every gate patch before it goes to validation. The same logic covers your maintainer's version. Claude is told to say in its report that a rewrite of a gate, whether by the user or by a maintainer, is new code again and needs the same review.